`ncr-writeup`, a skill in Anthropic's Claude for Manufacturing plugin, keeps the site's Quality Register of open nonconformance reports (NCRs) up to date. Each register row it writes is keyed by site and NCR reference:

```
<site>_<ncr_ref>
```

Closing an NCR is the user's decision. When the user tells it to close one, the skill sets that row closed and republishes.